# How Claude Code judges a `/goal` after each turn

The `/goal` command in Claude Code sets a completion condition and keeps Claude working until that condition is resolved. Underneath, it is a wrapper around a prompt-based Stop hook that is scoped to the current session. A Stop hook fires after every turn, and a prompt-based one has a model make the check. With `/goal`, whenever Claude finishes a turn, Claude Code passes the condition and the conversation so far to the small fast model that you have configured. This evaluator replies with a verdict and a short reason.

Three verdicts are possible:

- **Not yet met.** Claude carries on, and the evaluator's reason serves as guidance for the next turn.
- **Met.** Claude Code clears the goal. The transcript records either that the goal was achieved or that it ended at a limit written into its condition.
- **Impossible.** The evaluator has concluded that the condition can never be satisfied. Claude Code clears the goal and writes a failed entry, with the reason, into the transcript. No manual clearing is needed.

Only the first verdict continues the loop. The other two both remove the goal, and they differ in what the transcript says about the outcome.

The loop can also halt without a final verdict. If Claude responds to the evaluator for several consecutive turns without using a tool, Claude Code stops the loop and hands control back to you. The goal is not removed in this case. It stays set, and evaluation picks up again after your next prompt. A session that has gone quiet with its goal still in place may therefore need a new prompt from you rather than a new `/goal`.